Omar, a tooling engineer, checks branches three ways: in his terminal, from a script, and in the desktop app. The bug reports reach him in different forms, and he suspects something is misconfigured.

Claude Code's `/code-review` reports differently depending on where it runs. In a terminal session, where the command runs the review as a forked subagent, Claude writes the findings as text in the reply. A non-interactive `-p` run with text or JSON output also delivers them as reply text, so his script should read them there even when the output format is JSON.

A host application that requests the findings list, such as the desktop app, receives them through the `ReportFindings` tool instead. That request applies at every effort level, so changing effort in the desktop app doesn't switch the report to text.